**How can I recognize an external key object and its IDs in Claude API output?**

I've got a log full of JSON from different Anthropic organization endpoints and keep mixing up the identifiers. What marks a CMEK external key config?

Going by the example response of the beta Get External Key endpoint (`GET /v1/organizations/external_keys/{external_key_id}`), three values help. The `type` field reads `"external_key"`, the `id` begins with `ekey_`, and `user_profile_id` begins with `uprof_`:

```json
{
  "id": "ekey_01SDCCSbTxrXDpWc1phhtcfK",
  "type": "external_key",
  "user_profile_id": "uprof_01SDCCSbTxrXDpWc1phhtcfK"
}
```

That excerpt omits the other fields. The `id` value is the config's identifier, the one you pass as `external_key_id` in the path.